A Claude conversation can lose reasoning through model routing: a later request goes to a model unable to read the `thinking` blocks already in the transcript. With preserved thinking on the Claude API (Claude Fable 5.2 and Claude Haiku 5.5 are among its models), a model check, distinct from the check on edited history, decides readability. Migration reports keep such losses apart from edit-caused breaks, noting affected turns and recommending a routing choice. The identifier for this outcome is `model_binding_mismatch`.